**Registering an `Elicitation` command hook on Windows with PowerShell**

On Windows, a Claude Code `Elicitation` command hook, which runs when an MCP server requests user input, launches its script through PowerShell. The `command` is `powershell.exe`, the flags and script path go in `args`, and the matcher is the MCP server name, here `issue-tracker`:

```json
{
  "hooks": {
    "Elicitation": [
      {
        "matcher": "issue-tracker",
        "hooks": [
          {
            "type": "command",
            "command": "powershell.exe",
            "args": [
              "-NoProfile",
              "-ExecutionPolicy",
              "Bypass",
              "-File",
              "${CLAUDE_PROJECT_DIR}/.claude/hooks/answer-project-key.ps1"
            ]
          }
        ]
      }
    ]
  }
}
```